**Q: How far back does structured outputs support go in the Opus line? I need exact model IDs.**

It goes back to `claude-opus-4-5-20251101`. Seven Claude Opus models support structured outputs, the Claude Platform feature that makes a response follow a JSON schema you send with the request:

- `claude-opus-5-6`
- `claude-opus-5-5`
- `claude-opus-5`
- `claude-opus-4-8`
- `claude-opus-4-7`
- `claude-opus-4-6`
- `claude-opus-4-5-20251101`

Note that the Opus 4.5 ID carries a date suffix, `20251101`, and the other six IDs in this list have none. In the Python SDK, put any of these IDs in the `model` parameter of `client.messages.parse()` and pass your Pydantic model as `output_format`.